**Am I reading it right that the Zoom plugin's Android video example skips `login()`, even though chat calls it?**

You're reading it correctly. In the Android Contact Center examples of the Zoom plugin (anthropics/knowledge-work-plugins), the chat pattern calls `service.login()` before `service.fetchUI()`, and the video pattern has no such call. The video pattern gets its service from `ZoomCCInterface.getZoomCCVideoService()`, initializes it with a `ZoomCCItem` whose type is `ZoomCCIInterfaceType.VIDEO`, sets its video options, adds a `ZoomCCVideoListener` and fetches the UI:

```kotlin
val service = ZoomCCInterface.getZoomCCVideoService()
service.init(
    ZoomCCItem(
        entryId = videoEntryId,
        sdkType = ZoomCCIInterfaceType.VIDEO,
        serverType = CCServerType.CCServerWWW
    )
)
service.setVideoPreviewOption(VideoPreviewOption.ZmCCVideoPreviewOptionDefault)
service.setAutoJoinWhenVideoCreated(false)
service.setUseBackwardFacingCameraByDefault(false)
service.addListener(object : ZoomCCVideoListener {})
service.fetchUI()
```